**Briefing: "Running an AI-native engineering org" (Code with Claude session)**

*Speaker.* The session is given by Fiona Fung, whose title is Leader for Engineering and Product for Claude Code and Cowork. Her role covers both engineering and product for those two products.

*Premise.* The talk starts from a change in scale. Agentic coding, meaning software development in which an AI agent carries out coding work, can begin as a tool that individuals use and then become the default across a whole organization. At that point, according to the session's description, "the tool isn't the hard part…your processes are." The difficulty is placed in how the organization works, not in the software that it has adopted.

*Subject matter.* Fung uses Anthropic itself as the case, walking through how the bottlenecks changed there. The description names three:

- review
- ownership
- hiring

*Response.* Alongside the bottlenecks, the session covers what was done about them. Fung goes through the norms that her organization rewrote, and the stated purpose of rewriting them was to keep shipping.

*Summary.* In this Code with Claude session, the engineering and product leader for Claude Code and Cowork argues that org-wide agentic coding is mainly a process problem, and she draws on Anthropic's experience with review, ownership and hiring and on the norms that were rewritten.